The `submit-solution` skill in anthropics/cwc-workshops lays out five steps for Claude to follow when a StockPilot workshop attendee submits their work. Step 1 is to ask the attendee about their experience. Step 2 is to show them what they are submitting. Step 3 is to commit and push. Step 4 is to open the pull request with the feedback in its body. Step 5 is to confirm.